**Q: I've written a few Claude Code hooks, and I assumed `updatedInput` gets merged into the original tool call. So I only need to return the `command` field I changed, right?**

No. In a PreToolUse hook, `updatedInput` replaces the entire input object, so any field you don't echo back is lost. The safe approach is to start from the whole original `.tool_input` and modify just one field. A `jq` hook that redacts secrets from Bash commands builds it this way:

```
updatedInput: (.tool_input | .command |= gsub("sk_live_\\w+"; "REDACTED"))
```

That expression takes the complete `.tool_input` object, rewrites only `.command` by swapping each `sk_live_` key for `REDACTED`, and returns the object with every other field intact. Send it alongside a `permissionDecision` of `ask` or `allow`, the two decisions under which a rewrite is returned.